Tour names at a record label go into a web form and become labels on Claude projects. The developer has been replacing spaces with underscores and stripping commas just in case, and staff dislike the mangled results.

That workaround isn't needed. A project tag value sent through the Claude Admin API (beta, header `ce-project-tags-2026-10-09`) can contain spaces and commas, so `Summer Tour, North Leg` is valid as typed. The form should check other things. A value has 1 to 256 characters, so it can't be empty or longer than that. It can't start or end with whitespace, which makes trimming the input worthwhile. It also can't start with `anthropic:`, ignoring case, so `Anthropic:demo` and `ANTHROPIC:demo` are ruled out along with the lowercase form. Tabs, line breaks, other control characters and invisible characters are not allowed either.